**User profiles on Claude Platform on AWS and Claude Models on Google Cloud (Anthropic managed)**

A user profile represents one of your end customers, and a request that carries the profile's ID is attributed to that customer. Two cloud offerings let you keep these profiles on the same platform that serves your requests: Claude Platform on AWS and Claude Models on Google Cloud (Anthropic managed).

On Claude Platform on AWS, profiles live in your own organization on that platform. You create them through the platform's base URL with its authentication, and the principal making the call must hold the user profile IAM actions.

Claude Models on Google Cloud (Anthropic managed) follows the same pattern with different credentials. Profiles are created in your organization there, and the call authenticates with Google Cloud credentials, not an API key. You can reach the organization through the latest version of the platform's SDK client or through the organization-level base URL.

The two platforms agree on the remaining points:

- **Linking.** No link has to be set up before you send IDs, provided the profiles were created in your organization on that same platform.
- **Placement of the ID.** Each request carries it in the `anthropic-user-profile-id` header. The SDK's user profile argument sets that header for you.
- **Zero data retention (ZDR).** If you offer ZDR to end customers, you accept the **Platform Zero Data Retention terms** in the Verification Portal.